The `usage` field of a `message_delta` event reports token counts in a Claude Messages API stream, and those counts are cumulative. A `message_delta` event signals top-level changes to the final `Message`, and a stream has one or more of them. Each event's `usage` values are running totals rather than the increment since the previous event.